Trailing newlines in tool call string parameters are something Messages API code should tolerate when it moves from Claude Haiku 3.5 or an earlier Haiku model to Claude Haiku 5.5. The concern is code that checks those values by exact match. A newline character at the end of a value makes a strict comparison fail, so the matching logic has to allow for it.